Graham, a retired teacher, has been asking Claude how to support his brother, who has withdrawn and talks about giving up. He would also like weekly sessions for himself and wonders whether one phone number can cover both.

A crisis helpline, the kind Claude points to, covers the first need directly. Helplines help people worried about a friend or family member think through how to be there for them. Responders also listen without judgment, give in-the-moment guidance on overwhelming feelings and next steps, and work with callers who have thoughts of suicide or self-harm on a plan for staying safe. Weekly sessions are different: helplines provide immediate support, not ongoing therapy. They can, however, point Graham toward community resources, support groups, or mental health services for longer-term help. Services are listed at claude.findahelpline.com.